**An agent's history has grown too long; where does the summary go?**

After many tool calls, an agent on the Claude Messages API may want to carry forward a short summary instead of every turn. If the conversation is stored on the server, a continue request can only append to it. The summary, produced by your own code, belongs in a fresh create request as a normal message, with `system` and `tools` sent again. This is how compaction is done with message threads (beta header `message-threads-2026-08-12`), which have no compaction support of their own.